# Why the Manufacturability Check Comes First in Claude for Manufacturing

Claude for Manufacturing is an Anthropic plugin in the GitHub repository anthropics/claude-plugins-official, published as a reference implementation that is not actively maintained. Its `customer-inquiry-intake` skill handles incoming RFQs (requests for quote) and recommends whether the plant should bid. The skill's reference file, `bid-no-bid.md`, builds that process on an argument about the cost of quoting.

A quote often consumes hours from the most senior person in the department. In the file's words, "Quoting a job you will lose, or one you should not want, is pure cost." It names four warning signs: the wrong material, a tolerance the plant has never held, a size outside the envelope, and an impossible date. A job with one of these is either lost, or won and then run at a loss. A defensible no-bid therefore counts as a win, because it hands those hours back to RFQs the plant can win.

The order of work follows from that argument. The constraint check runs ahead of two things: the questions sent to the customer and the bid/no-bid call. A job that cannot be built as specified is caught at intake, before anyone has spent hours pricing it, and the customer is not asked a string of questions about a part the plant physically cannot make.

The check measures the request against the plant's capability profile, which is captured earlier by the plugin's `onboarding` skill. The profile records five things:

- materials
- processes
- size envelope
- demonstrated tolerance capability
- certifications held

Comparing the request with this profile is step 1 of the bid/no-bid process.